**Can I control `/advisor` from a headless Claude Code session?**

You can, starting with Claude Code 2.1.260, which added a text form of the command. It works in the desktop app, in Remote Control, and in other headless sessions, meaning those run with `-p` or through the Agent SDK. The three forms are:

```
/advisor
/advisor <model>
/advisor off
```

The same release brought `/reload-plugins` to headless sessions as well. As a result, that command shows up in the command lists of Claude Code Desktop and the SDK.